"We log in at `app.eu.amplitude.com`, and we'd like Claude to build dashboards for us," an operations manager at a bike-rental startup tells her admin. He has to pick how Claude Tag will authenticate to Amplitude.

Her login address decides it. Signing in at `app.eu.amplitude.com` rather than `app.amplitude.com` means Amplitude hosts the organization's data in its EU data center. The **Sign in to Amplitude as Claude** option connects to the MCP server for the US data center, `https://mcp.amplitude.com/mcp`, so this company uses **Paste an API key**, which runs analytics queries.

The general rule for the Claude Tag Amplitude connector has two parts. Use the API key route when Claude should be limited to read requests or when the data is in the EU data center. Choose Amplitude sign-in, for US-hosted data, when Claude should also build or change content, such as creating a chart or updating a dashboard.